**I tweaked the `system` prompt mid-conversation on Claude Haiku 5.5, sent the old thinking blocks back, and got no error. So that edit is safe?**

The lack of an error doesn't show that. Claude Haiku 5.5 thinking blocks are subject to a prefix check: a block is valid only if the `system` prompt, the `tools`, and all earlier messages are the same as when it was produced. Your edit changed one of those.

A request that fails the check might return a 400 error, and it might not. Write your code to handle both outcomes, the rejected request and the one that comes back without a 400. Better still, avoid the failure by keeping conversations append-only and leaving earlier turns, tools and the system prompt unchanged.